New hires at a plant-identification app are told, in a wiki note, which release of the Anthropic Terraform provider to install so that they match everyone else. The note is usually out of date.

Terraform already keeps that record. On `terraform init`, it selects the provider's newest release and writes the choice to `.terraform.lock.hcl`. Committing that file to the repository makes every machine use the same release, so the wiki note can go.

The recorded release stays put until someone deliberately moves it:

```bash
terraform init -upgrade
```

The lock file is different from state in this respect. `.terraform.lock.hcl` belongs in version control, while `.tfstate` files should never be committed.